One successful tool call does not show that edited settings work while two Docker Compose projects are serving the same Claude Enterprise MCP tunnel, because the old project may have been the one that took it. The reverse also applies: real calls from members can already land on the new project before you have tested it. Both effects start as soon as the second project's tunnel client has connected, and they last until the first project is stopped. This shared handling of calls is part of the no-gap change, and it begins at the step "Start the new tunnel client".